**Q: I thought the Compliance API on the Claude Platform only recorded what administrators do. Is admin activity the whole scope?**

No, admin activity is only part of it. As of Anthropic's announcement on March 30, 2026, the Claude Platform Compliance API tracked two categories of activity. One is admin and system activities, meaning actions that modify access to resources or their configuration, like creating an API key. The other is resource activities, meaning user-driven actions that create or modify resource data, like creating a file. Because of that second category, the logs reach beyond administrative changes.